**Claude Desktop 1.1.5368 and local scheduled tasks**

Claude Desktop 1.1.5368 is the minimum version for local scheduled tasks in Claude Code Desktop. A local scheduled task starts a new Claude session on the user's own machine at a chosen time and frequency, with access to their files and tools. Version 1.1.5368 and every later release meet the requirement, while earlier releases of the app do not.